**Quick one: what goes in the `file=` argument when I upload a PNG to Anthropic's Files API from Python?**

A three-part tuple of filename, content and content type. For a PNG the content type is `"image/png"`, and the tuple is the same form that a PDF upload takes.

```python
import anthropic

client = anthropic.Anthropic()

image_file = client.files.upload(
    file=("photo.png", open("photo.png", "rb"), "image/png"),
)
print(image_file.id)
```

Keep the `id` on the returned object. It's the file ID that you pass as `file_id` when a Messages API request needs the image, so the picture doesn't have to be uploaded again. The Files API is out of beta: call `client.files` with no beta header, on Python SDK 0.124.0 or later. It isn't available on Amazon Bedrock or Google Vertex AI.